The `infringement-triage` skill, in the ip-legal plugin of Anthropic's claude-for-legal repository, warns that one set of facts can implicate several IP rights. Its example is a competitor's product that uses your logo (trademark), is a near-copy of your product (possible patent, copyright on packaging, possible trade dress) and was launched by a former employee (trade secret). Claude is told to run a separate triage for each right, because each has different factors, jurisdictional rules and remedies.